**The Workload identity page and MCP tunnels**

The Workload identity page in the Claude Console, at `platform.claude.com/keys/workload-identity`, is where a federation rule is created directly when the setup component is going to create the MCP tunnel itself. When the tunnel is created in the Console instead, switching on **Set up programmatic access** during creation lets the setup component authenticate through Workload Identity Federation. In both cases, note down the federation rule ID (`fdrl_...`) and the organization ID. MCP tunnels on Claude Platform are a research preview feature.